**New to Claude Managed Agents. Do I need to switch thinking on for my agent, or is it off until I ask for it?**

You don't need to switch it on. On Claude Managed Agents, the platform's default for thinking is on, and the model chooses when to think. A session left at the default can reason before it acts, but the decision about when to do so belongs to the model.

Anthropic's internal defect-search benchmark ran on Claude Managed Agents with thinking left at that default. Its configurations covered Claude Haiku 5.5, Claude Sonnet 5.5, Claude Opus 5.5, Claude Fable 5.1, and Claude Fable 5.2, so its scores and costs all come from runs with thinking on.